While following a teammate's screenshot, a QA engineer can't find the menu item it shows for browsing add-on packages; her menu has different wording. The Code tab of the Claude Desktop app can show either of two entries for reaching the plugin browser, where plugins (reusable packages of skills, agents, hooks, MCP servers, and LSP configurations) are installed. She should be in a local session or an SSH session, then click **+** next to the prompt box and look at what the menu offers:

- If it lists **Add plugins**, she selects that.
- If it lists **Plugins**, she selects it and then **Browse plugins**.
- If **Browse plugins** is missing from that submenu, she selects **Manage plugins**.